No tables, charts or links can go into a Canva Doc produced by Anthropic's Small Business plugin, a limit set in `shared/artifact-style.md`. Within that limit, the plugin uses the Canva connector to make a fresh, date-named design on every run, with the text placed verbatim. Should Canva be disconnected during a run, Claude is instructed to tell the owner and supply the HTML artifact (a styled page in the conversation), so the document is still delivered. An owner gets this delivery by storing the document format preference `canva`.